Graduate students using a plasma-simulation helper built on Claude Opus 5.5 want faster derivations, and its maintainer considers telling the agent to hurry.

The Claude API technique is a sentence at the end of the task plus an elapsed-time clock appended to the newest `user` message before every request:

```
Time matters here: do not spend time that can be avoided, and the earlier a correct result is obtained, the better.
[elapsed 252s]
```

It paid poorly on Anthropic's 70 research-level physics problems (September 24, 2026; `medium` effort; four attempts each; Python, a shell and a file editor in an offline sandbox; no search tools). The single agent lost 3.0 points for 7% less time and 4% lower cost on the typical problem. Its 14% average time saving came entirely from one problem. An agent team's typical time changed by 3% or less, with no clear score change.